**Troubleshooting routing and actuals loads in Claude for Manufacturing**

These symptoms come from deliberate rules in the plugin's data-consolidate skill, which loads routings (setup and run times per operation) and operation actuals (hours booked on production work orders).

**An export was not treated as a routing.** Recognition rests on header signature, not exact column names, since those vary by ERP. Case is ignored and punctuation is folded as in rung 3, the punctuation step of the skill's normalization ladder. Check the five required fields: part number; operation sequence, for instance `op_seq`, `operation` or `oper no`; work center or resource; setup time; run time per unit. Revision, operation description, a time unit column, an as-of or effective date and an outside-processing flag are common but not required.

**A file of hours never reached `operation_actuals`.** Look for the operation sequence. A work order with hours and no sequence is named a work order cost file and not loaded there. True actuals need a production work order, operation sequence, work center, hours booked (setup and run, or lumped) and quantity completed, usually with part number, closed date and unit of measure.

**One operation shows minutes on one tab and hours on another.** Both rows are flagged with both units named, and the values stay as written. The exact conversion is withheld from the dataset because silent harmonizing would conceal that the two systems disagreed.

**`cell` is null.** The field is filled on both tabs from the `Machine classes` table (columns `Work centers` and `Cell`) under `### Machining data` in `## Plant context`. A work center in no row is listed in the report with a null cell. If all are null because the table is absent, the report notes the missing map once.